**Q: Parsing rules for keyboard input from Claude's browser toolset? I want my handler right the first time.**

The `key` member of `browser_toolset_20260801` receives `text` in one of three forms: one key (`"Enter"`), a chord joined with `+` (`"ctrl+a"`), or a sequence separated by spaces (`"Backspace Backspace"`). An optional `repeat` runs from 1 to 100 and is 1 when omitted.

```json
{ "text": "Enter", "repeat": 2 }
```

That input presses Enter twice. Holding is a separate member: `hold_key` takes a key or chord in `text` plus a `duration` of 0 to 30 seconds, and keeps it pressed that long. Both ranges are stated to Claude but not enforced by the Claude API, so check them in your handler.